A mind-mapping app stores ideas that branch into sub-ideas without limit, and its creation tool's schema loops back on itself. The developer wants Claude to generate dozens of maps from one script.

Programmatic tool calling on the Claude API lets Claude's code call tools inside a code execution container (tool version `code_execution_20260120` or later). It refuses custom tools whose `input_schema` has a recursive `$ref`: the request fails with a `400 invalid_request_error` containing `Circular $ref detected`. The cycle can be removed in two ways.

The first is to unroll the recursion to a fixed depth. She spells out, say, three levels and describes deeper nesting in the innermost level's `description`. The second is to replace the recursive property with a plain object and let its `description` explain the shape:

```json
"branches": {
  "type": "object",
  "description": "Maps each sub-idea title to an object of this same shape."
}
```